`debug-model`, a slash command in the financial-analysis plugin of Anthropic's anthropics/financial-services repository, gives Claude a list of five kinds of problem to look for when it audits a financial model. They are broken formulas, balance sheet imbalances, hardcoded overrides, circular references and logic errors. The command directs Claude to do this audit after loading the `audit-xls` skill with scope **model**.